**I installed Claude Code globally with npm and I'm not sure it's updating itself. How would I find out?**

Claude Code 2.1.153 added two ways to tell. When an npm global install can't auto-update, Claude Code shows a notice, and it shows that notice only one time. The `/doctor` command lists the fixes for the problem.

The same release made the `claude doctor` command report the result of your last update attempt, so you can check how the most recent update went by running:

```bash
claude doctor
```